Sam builds tooling for a design agency. His Claude Code plugin has a base set of features that everyone needs and several optional add-ons, and he wants the add-ons kept apart from the base while shipping everything together.

The plugin-structure skill of the plugin-dev plugin (anthropics/claude-plugins-official) calls the fitting layout "Plugin Within Plugin" and recommends it for modular functionality, optional features and plugin families. There is one manifest, `.claude-plugin/plugin.json`. A `core/` directory holds core functionality, and an `extensions/` directory holds optional extensions, each with its own `commands/` and `agents/` directories.

```
plugin/
├── .claude-plugin/
│   └── plugin.json
├── core/
│   ├── commands/
│   └── agents/
└── extensions/
    ├── extension-a/
    │   ├── commands/
    │   └── agents/
    └── extension-b/
        ├── commands/
        └── agents/
```